**`match` and `target` on a `FederationRule`**

`match` and `target` are nested objects on the `FederationRule` that the Claude API's Archive Federation Rule endpoint returns. An example response shows them like this:

```json
{
  "match": {
    "audience": "audience",
    "claims": {
      "foo": "string"
    },
    "condition": "condition",
    "subject_prefix": "subject_prefix"
  },
  "target": {
    "service_account_id": "svac_01SDCCSbTxrXDpWc1phhtcfK",
    "type": "service_account",
    "service_account_name": "service_account_name"
  }
}
```

Here `match` holds `audience`, `claims`, `condition` and `subject_prefix`. The `target` has the type `service_account` and carries `service_account_id` and `service_account_name`.